**`BetaManagedAgentsBedrockSessionThread`**

`BetaManagedAgentsBedrockSessionThread` is the object returned by Archive Session Thread, a beta Claude Managed Agents endpoint on Amazon Bedrock. It describes one execution thread within a session, and its `type` is always `"session_thread"`. Alongside `type`, the object has ten fields:

- `id`
- `agent`
- `archived_at`
- `created_at`
- `parent_thread_id`
- `session_id`
- `stats`
- `status`
- `updated_at`
- `usage`